**Q: A colleague told me the playbook-monitor agent in Claude for Legal rewrites our contract playbook by itself when practice changes. Is that how it works?**

Not quite. The playbook-monitor agent proposes playbook updates when a clause has drifted, and pending proposals are reviewed and approved with `/commercial-legal:review-proposals`. It is one of three scheduled agents in the commercial-legal plugin of Anthropic's Claude for Legal. The renewal-watcher agent does a weekly sweep of the renewal register, and the deal-debrief agent surfaces signed agreements with deviations, also weekly. Scheduled agents in the repository live under `<plugin>/agents/` as markdown files with a cron-style schedule.